Adaptive thinking, the Claude mode in which the model determines for each request whether to think and how much, can be steered with the effort setting or with prompt wording. Any such steering change should be measured before it ships. Send an identical set of requests twice, once with the change and once without it, then compare four things: how often Claude thinks, output tokens, latency, and answer quality.